A consultant named Adaeze builds admin tooling for two clients. One has a Claude Enterprise organization and the other has a Claude Platform (Claude Console) organization. She would like to give both the same script for refusing staff requests for connectors.

Only the first client is eligible. The script would call the Deny Connector Request endpoint, `POST /v1/organizations/connector_requests/{directory_connector_id}/deny`, which belongs to the Connectors API. That API is in beta and is available to Claude Enterprise organizations only. It is not available to Claude Platform (Claude Console) organizations, and it is also not available to organizations with HIPAA readiness enabled, so Adaeze confirms that her Enterprise client does not have that turned on.

For the eligible client, each request needs the header `anthropic-beta: ce-connectors-2026-09-16` and an Admin API key with the `write:connector_requests` scope.